**Console edits are instant, right? I picked a default workspace, saved, and the exchange still says `unauthorized_client`, so my fix must be wrong.**

Not necessarily. For a Claude Platform OAuth linked billing app (beta), a change saved in the Claude Console can take a few minutes to reach `auth.claude.com`. An exchange attempted just after saving may therefore be refused even though the setup is now correct. Wait a little and retry with the same authorization code, which this refusal doesn't use up.

Keep an eye on the clock, because the code lasts only 5 minutes. If it expires before the change arrives, send the customer to approve again and exchange the new code.